The External Researcher Access Program was the route through which researchers could request ongoing access to Claude Opus 4 (`claude-opus-4-20250514`) and Claude Sonnet 4 (`claude-sonnet-4-20250514`). Anthropic pointed to it when both models were retired on June 15, 2026, the date from which Claude API requests to them returned an error. Access had to be requested.